# Refactoring note: retire the second HTTP client

**Situation.** A Python service calls Claude through the Anthropic Python SDK. For one endpoint that has no typed method, a developer added a separate hand-written HTTP call, on the assumption that the SDK stops at its documented methods.

**Why the assumption is wrong.** The types exist to make the documented API convenient. They are not a boundary: the same library can still reach undocumented endpoints, parameters, or response properties.

**The replacement.** The client object has methods named after HTTP verbs, among them `client.get` and `client.post`. With `/foo` standing in for the real path, the call becomes:

```python
import httpx2

response = client.post(
    "/foo",
    cast_to=httpx2.Response,
    body={"my_param": True},
)

print(response.json())
```

**What the service gains.** Requests made this way respect the options set on the client, retries included, so that configuration no longer has to be duplicated. The service also registers an OpenTelemetry tracer provider, and with one registered the SDK emits a span for every request that it sends. Those spans can go to the team's observability platform.

**A related case.** Sometimes the endpoint is documented and only one parameter is missing from the types. Keep the typed method and add the parameter with a request option: `extra_query`, `extra_body`, or `extra_headers`.

**The risk to review.** Anything supplied through an `extra_` option overrides a documented parameter that shares its name. For security reasons, these options should receive trusted input data and nothing else.